**Temporary scratchpad files in Claude's agentic coding**

A "temporary scratchpad" is a file that Claude creates for testing and iteration before it saves its final output. Anthropic's prompting guidance for current models, which covers Claude 4.6 and later models and Claude Haiku 4.5, notes that the latest Claude models sometimes work this way, particularly with code. Python scripts are the most typical form. Working through temporary files can improve outcomes, and agentic coding use cases benefit in particular.